The Claude SDK sets the right beta header on every dream, session and memory store call in Claude Managed Agents. Dreams are research preview jobs that reorganize a memory store using past sessions. In this Python example, the first call is sent with `dreaming-2026-04-21` and the second with `managed-agents-2026-04-01`, although the code names neither:

```python
dream = client.beta.dreams.retrieve(dream.id)

session = client.beta.sessions.create(
    agent=agent_id,
    environment_id=environment_id,
    resources=[
        {"type": "memory_store", "memory_store_id": output_store_id},
    ],
)
```